Before scripting changes to Claude's network rules in Claude Tag, check two things. First, your organization must be a Claude Enterprise organization, because no other kind has access to the Claude Tag API. Second, the API has beta status rather than general availability. The beta header that goes with it is `experimental-claude-tag-2026-10-21`.